`(new ConsoleSpanExporterFactory())->create()` returns the exporter at the center of a three-object nest that prints Anthropic PHP SDK spans to the console. That OpenTelemetry exporter is the argument to `new SimpleSpanProcessor(...)`, and the processor is the argument to `new TracerProvider(...)`. The finished provider must be registered before the first call that should be traced.

```php
use OpenTelemetry\SDK\Trace\SpanExporter\ConsoleSpanExporterFactory;
use OpenTelemetry\SDK\Trace\SpanProcessor\SimpleSpanProcessor;
use OpenTelemetry\SDK\Trace\TracerProvider;

$tracerProvider = new TracerProvider(
    new SimpleSpanProcessor((new ConsoleSpanExporterFactory())->create()),
);
```